The Brand Voice plugin's Tone-by-Context Matrix lists tone settings and a principle for each content type. Social media gets Low-Medium formality, High energy and Low technical depth ("Brevity and personality"). Customer success gets Medium formality, Warm energy and Medium technical depth ("Empathy and competence"). Internal comms get Low formality, Medium energy and a technical depth that varies ("Authentic, less polished").